Even a project tag key that accepts any value has a cap on how many different off-list values it can take in the Claude API's beta. After the cap is reached, a caller can reuse a value the key has had before or move to another tag key. A third option needs an owner, who switches the key to a list in claude.ai's settings, with the value then added to the list. The HTTP 400 error for this limit is `too_many_unlisted_tag_values`.

```
error_code: "too_many_unlisted_tag_values"
```